**Restrictions that apply at launch before the configuration download**

If an administrator has turned **Allow local MCP servers** off or **Block nonessential services** on in the Enterprise Admin Console, Claude Desktop 2.7032.0 and later remembers that at the next launch, before new settings download. **Block auto-updates** turned on joins those remembered restrictions from version 7.37095.0. The device likewise retains the **Default Quick Entry shortcut** and **Microsoft 365 native sign-in broker** settings, both telemetry switches (**Block nonessential telemetry** and **Block essential telemetry**), and the organization's name and ID. Together these live in the on-device copy of the last downloaded configuration.